**Choosing the right admin portal in Claude for Government**

Managing the users, seats, or settings of one organization in Claude for Government is the job of that organization's owners, and they do it in the organization admin portal. Overseeing the agency's overall deployment, with every organization in view at once, is a different role. That work belongs to tenant administrators and happens in the tenant admin portal.